`api_key_scope_missing` is the `403` code that the Claude Tag API (beta, Claude Enterprise only) returns when the API key lacks the scope that the endpoint requires. The message names both scopes:

```text
the API key lacks the scope this request needs: `read:claude_tag` for a read, `write:claude_tag` for a change
```

Resolve it by sending the request with a key that holds the right Claude Tag scopes.